An agent that fills in supplier order forms runs every action in a response, one after another. When a click on a field fails, the developer's home-made loop still types the quantity and presses submit, and the order comes out wrong. Claude Platform's browser use tool has a rule for this case: stop at the first failed call in a turn. If you use the browser toolset class (beta, Python and TypeScript SDKs) with your own loop instead of the SDK's tool runner, enforcing that rule is your job. The later calls aren't dropped, though. Each gets a `tool_result` without being executed. In Python, with `browser` as the toolset instance:

```python
failed = False
for call in calls:
    if failed:
        results.append({
            "type": "tool_result",
            "tool_use_id": call.id,
            "toolset_name": call.toolset_name,
            "content": "Not executed: an earlier action in this turn failed.",
            "is_error": True,
        })
        continue
    result = browser.tool_result(call)
    failed = bool(result.get("is_error"))
    results.append(result)
```